Claude Opus 4.5 and Claude Opus 4.1 code has five things to strip from Messages API requests bound for Claude Opus 5.6: prefilled assistant turns, sampling parameters, the `disabled` thinking type, thinking budgets, and forced tool use. An effort level replaces the budget, and `auto` replaces the forced choice. Computer use moves to the toolset, with an updated agent loop. Replace `output_format` with `output_config.format` too, spelled `output_config.format_` in Ruby, `outputConfig.format` in Java and PHP, and `OutputConfig.Format` in C# and Go.